A salesperson on an institutional desk is new to a company and wants to find the pages of a first-coverage report that simply explain the business, its leaders and its rivals.

In a report built with the initiating-coverage skill, part of the equity-research plugin in Anthropic's financial-services repository, that is the Company 101 section on pages 6-17. Phase B of Task 5 (Report Assembly) gives it eight level 1 headings, in this order:

1. Company Overview
2. Company History
3. Management Team
4. Products & Services
5. Customers & Go-to-Market
6. Industry Overview
7. Competitive Landscape
8. Market Opportunity

The text under each heading is copied verbatim from Task 1, the skill's company research document, with its markdown formatting converted to Word paragraphs. The salesperson's questions about leadership and rivals fall under Management Team and Competitive Landscape.